**Briefing: the ClickHouse Best Practices plugin**

ClickHouse Best Practices is a plugin offered in Claude's marketplace. Its listing sums it up in one line: "28 best practice rules for ClickHouse schema design, query optimization, and data ingestion — prioritized by impact".

*Developer status.* The plugin's developer tier is Verified. In the marketplace, that tier marks plugins that come from developers whose identity Anthropic has verified.

*Contents.* The listing shows six skills under "What's included", each with a description of when it should be used:

1. chdb-datastore
2. chdb-sql
3. clickhouse-architecture-advisor
4. clickhouse-best-practices
5. clickhouse-js-node-coding
6. clickhouse-js-node-rowbinary

*The rules skill.* One of the six, clickhouse-best-practices, carries the same name as the plugin. Its description is emphatic: it is marked "MUST USE when reviewing ClickHouse schemas, queries, or configurations." The description says that the skill's rules must be checked before any recommendations are given, and it instructs Claude always to read the relevant rule files and to cite specific rules.

*Two rule counts.* The listing gives different numbers in different places. The plugin's headline speaks of 28 best practice rules, while the description of the clickhouse-best-practices skill states that it contains 31 rules. Anyone quoting a count should say which of the two it comes from: 28 is the figure in the plugin's summary, and 31 is the figure in the skill's own description.